**My Claude Code plugin imports `../shared-utils`. It's fine with `--plugin-dir` and broken once installed. Why?**

The installed plugin no longer runs from your source tree. Claude Code copies an installed plugin into its cache and loads that copy. When you test with `--plugin-dir`, the plugin loads from its source directory, where `../shared-utils` really does sit next door. In the cache, any path that climbs out of the plugin's own directory points at nothing, so you get errors naming that path.

There are two fixes. You can move the shared files into the plugin directory so they travel with it, or you can create a symlink inside the plugin directory and reference the shared files through that link.